**`desktopHome` left unset: a breaking change**

`desktopHome`, a Claude Desktop setting for third-party (3P) deployments, was the subject of a breaking change in v4.4212.0 (2026-10-29). The release changed an unset `desktopHome` to read as `standard` at launches after 12:00 PM PT on November 10, 2026. With that reading, Unified Claude opens with Cowork on, and it does so even where `coworkTabEnabled` is `false`.